**From an experienced OIDC integrator:** My library supports ES256 but is configured for RS256, and Sign in with Claude tokens fail. I assume the algorithm in my client config gets negotiated with Anthropic. True?

**Answer:** No negotiation happens through that setting. An algorithm option in your library or service controls only which ID tokens it accepts. The single control over how Anthropic signs them is the app's **ID token signing algorithm** switch in the Claude Console, and apps get ES256 until that is changed. Since your library can verify ES256, the preferred fix is to set it to ES256 and leave the app alone. Switching the app to RS256 is meant for libraries that can't verify ES256. Signing in with Claude is a Beta Service and can change.